The `shopping_agent_sdk` README, in Anthropic's `anthropics/commerce-agents` repository, gives a short rule for when to pick this runtime: "Choose it when your host consumes a finished turn and the SDK's loop is what you build on." The host is the application that embeds the shopping agent, and the SDK is the Claude Agent SDK. Both conditions apply: the application takes each turn's output once the turn is complete, and it is built on the SDK's agent loop.